Ingrid, a freelance developer, set up an Anthropic organization for a bakery chain's ordering project and never added anyone else. On her last day she tries to take herself off it, and the request is rejected.

What she has hit is the `cannot_remove_last_member` error in Anthropic's organization Users API. It has HTTP status 400 and means that the user is the organization's only member. The error's `details` field is a `CannotRemoveLastMemberErrorDetails` object, which contains the error code:

```json
{ "error_code": "cannot_remove_last_member" }
```

The remedy is a matter of order: another member must be added before this one can be removed. Once someone from the bakery chain has been added to the organization, Ingrid is no longer its only member, and she can repeat the Remove User call, `DELETE /v1/organizations/users/{user_id}`, with her own user ID.